**Q: We already use the Messages API. To get Citations working, we'll need to put our files in some file storage first, right?**

No. Anthropic's June 23, 2025 announcement states that Citations doesn't require file storage. Citations is the API feature that lets Claude reference the exact sentences and passages it uses from your documents, and you supply those documents by adding them to the context window. The feature also integrates with the Messages API, the interface you are already using. Anthropic cites these two properties, no file storage and Messages API integration, as the reasons for its claim that the approach offers superior flexibility and ease of use.